Deploying a cloud function, adjusting hosting configuration, reaching storage, handling authentication users and working with a Firestore database are all Google Firebase tasks that a developer can carry out while staying inside the development environment. What brings these tasks into Claude Code is the Firebase plugin, the MCP integration found in the Claude plugin marketplace.